An application built on the TypeScript Agent SDK can read the result of `/context` as structured data. The `SDKAssistantMessage` that delivers the `/context` result holds the report in its `context_usage` field, with token totals and a breakdown by category. From Agent SDK v0.3.232 onward, the package `@anthropic-ai/claude-agent-sdk` exports the type of that object under the name `SDKContextUsage`.

```typescript
// message is the SDKAssistantMessage that delivers a /context result
const usage = message.context_usage;
```